Farid owns his agency's Claude Team plan and can install GitHub Apps in its GitHub organization. He wants Claude to start checking pull requests in three client repositories on github.com.

Code Review for Claude Code does this (Team and Enterprise plans, not with zero data retention enabled). Farid sets it up as follows:

1. Go to Organization settings > Claude Ship (claude.ai/admin-settings/claude-ship).
2. Turn on the switch under Review and click "Turn on." If a "Connect GitHub" window opens, click "Connect" and authorize Claude on GitHub.
3. Follow the prompts to install the Claude GitHub App.
4. Choose the repositories to enable.
5. Set when reviews run for each repository with the Review Behavior dropdown.

These steps cover github.com. Repositories on a self-hosted GitHub Enterprise Server (GHES) instance follow a separate guide, "Claude Code with GitHub Enterprise Server."